**Which port does my TLS proxy need to front for the self-hosted Claude Managed Agents console? And can I skip HTTPS on an internal network?**

Put a proxy that terminates TLS in front of port 8400. That is how the console, the webpage the server serves at the same address as its API, gets served over HTTPS.

Skipping HTTPS won't work for people reaching the server by an internal hostname or a network IP address. Over plain HTTP, console sign-in works only at `localhost` or `127.0.0.1`. Any other address needs HTTPS through the proxy. Serving over HTTPS is one of three sign-in steps an administrator completes, alongside setting up single sign-on and adding the console's address to the identity provider application.